Amazon Bedrock and Claude Models on Google Cloud (Google managed) are partner-operated platforms with independent regional pricing, so Anthropic's 1.1x data residency multiplier does not describe their regional costs. That multiplier is the premium for US-only inference on Claude 4.6 and later models. It applies on the first-party Claude API, on Claude Platform on AWS, on Claude Models on Google Cloud (Anthropic managed), and in Claude in Microsoft Foundry for deployments of the US Data Zone Standard type.